Zacks Connect AI is a Model Context Protocol (MCP) server, according to the Zacks Data plugin listing in the Claude marketplace. The listing says that the server plugs four kinds of information from Zacks Investment Research into AI assistants: the Zacks Rank, estimates, fundamentals and market news. Claude, ChatGPT and Cursor are the agents it names, along with other MCP-compatible agents.